# Pull request description: script to swap a `wag` credential

**Why.** Our Claude Managed Agents ticket agent authenticates to its MCP server with a workload authorization grant (WAG), stored as a `wag` vault credential. We sometimes need to alter its `auth` fields. An update can change only `display_name` and `metadata`, so any `auth` change means a new credential.

**What the script does.**

1. Records the credential's current values. This comes first because an archived `wag` credential has no value for `scope`, `aud_tenant` or `issuer`.
2. Archives the old credential (deleting also works).
3. Creates the replacement:

```bash
curl --fail-with-body -sS \
  https://api.anthropic.com/v1/vaults/vlt_011CZkZDLs7fYzm1hXNPeRjv/credentials \
  -H "Authorization: Bearer $(ant auth print-credentials --access-token)" \
  -H "anthropic-version: 2026-10-21" \
  -H "anthropic-beta: managed-agents-2026-04-01" \
  -H "content-type: application/json" \
  -d '{
    "display_name": "Tickets",
    "auth": {
      "type": "wag",
      "mcp_server_url": "https://mcp.example.com/mcp",
      "scope": "tickets:read"
    }
  }'
```

**Reviewer notes.** Keep the `anthropic-beta` header. WAG is in beta on every model, offered through the Managed Agents API on the Claude API, and `managed-agents-2026-04-01` is required.

**Second use.** The script also helps after a refusal. When the authorization server refuses a grant, Anthropic backs off before it sends another, and new sessions are subject to the same wait. Messaging the session again retries, while replacing the credential requests a new token immediately. In that case, run the script with the recorded values unchanged.